A product manager tweaks the wording of the planner prompt in the road trip planner quickstart from anthropics/claude-quickstarts, runs the setup script again, and sees it stop with an unfamiliar message. Normally a re-run is routine: `./agents/setup.sh` calls `ant apply --yes agents environments vaults`, and on later runs apply publishes file edits onto the same resources it created the first time. When it prints `refusing to apply`, a resource was changed or archived in the Console, so the files and the live resource have diverged outside the script. The `--force` flag exists, but the quickstart's CLAUDE.md tells Claude to show the user the reason for the refusal before reaching for it. The manager sees what was changed in the Console first.